A single question that needs an answer, a problem that a person wants to think through with a partner, and a task with little context and no spread of files or sources all point to the same choice. None of them calls for handing a whole job to Claude Cowork, Anthropic's mode for delegated work. These cases are a better fit for Claude Chat, where the user steers a conversation turn by turn.